Fetch the feature's documentation page before writing it off. When planning latency tests for a Claude API workload, a cached table of platform availability cannot alone justify dropping a lever, meaning a candidate latency change. A lever that never runs gives the eval nothing to measure, so a wrong exclusion stays wrong. The measured search therefore requires that check on the fetched page before any lever is labeled "not available".